The `/effort` picker and the `--effort` flag in Claude Code both respect an organization effort limit, which is a maximum effort level set by Claude Enterprise admins. The picker omits levels above the cap, and a higher level named with `--effort` or `/effort` runs at the cap. Where the warning appears depends on the kind of run. A plain-text `--print` run started with `--effort` above the cap writes a warning to stderr that names the requested and applied levels. Interactive sessions, `json` or `stream-json` output, and background agents send it to the debug log.